"Agents" is the last topical part of the Claude Academy course "Claude with Amazon Bedrock", placed just before the final assessment. Its seven lessons are Claude Code in action, Enhancements with MCP servers, Parallelizing Claude Code, Automated debugging, Computer Use, How Computer Use works and Qualities of agents. MCP here means the Model Context Protocol, which the preceding part of the course covers.